**Decision guide: when a pattern check should not run**

The root-cause-capa skill in Anthropic's Claude for Manufacturing plugin sets conditions on its pattern checks. Several depend on the NCR, the nonconformance report for the problem under investigation.

**Does the NCR have measured values?** The statistical process control (SPC) drift check needs them. If the NCR has no measurements, or carries the following flag, the skill tells Claude to skip the check and say why:

```
is_subjective: true
```

A qualitative impression must not be put in its place.

**Do the timestamps align?** The maintenance-correlation check asks whether the machine was serviced, adjusted or repaired shortly before the failures started. A repair is a change and therefore a candidate cause, including because it may have been done wrong. Since the question depends on aligned timestamps, the check is gated on `time-alignment.md` verifying. When alignment fails, the check does not run and the output says so.

**What did the history search return?** The NCR already carries a recurrence finding from the history search made when it was created. The skill reads that finding forward, weights it heavily, and does not re-derive it. When the value is `no_searchable_history`, that is not a first occurrence and must never be written as one.

**How is the outcome recorded?** Three states are kept apart: the check came back clean, the check found something, or the check could not run. Merging them misleads, according to the skill, so any check that could not run is reported separately. A check that ran and found nothing counts as evidence and belongs in the appendix. "Failures did not cluster by shift or by operator" is the kind of clean result that gives lot clustering its meaning.